**Q: My agent uses an MCP server we run ourselves. Do I flip `allow_mcp_servers` on so the sandbox can talk to it?**

Leave it off, which is the default. Claude Managed Agents (beta) connects to MCP servers from Anthropic's servers, so in a `limited` cloud environment `allow_mcp_servers` opens no host to sandbox code.

The recommended setup is to keep it `false` and put the host of each MCP server you operate or trust in `allowed_hosts`. Be aware of the side effect: every host in that list becomes reachable by code in the sandbox as well.

The name varies by SDK: `allowMcpServers` in Java, `allowMCPServers` in PHP, `AllowMcpServers` in C#, and `AllowMCPServers` in Go.